A contractor joining a music-licensing company is handed three tasks for its rights-lookup assistant, which uses Claude on Amazon Bedrock: turn on Anthropic's enterprise safeguards, sort out where data is stored, and handle the keys. He has begun piecing together instructions from chat threads and old notes.

A single AWS document replaces those notes. The steps for setting up Enterprise Frontier Safeguards (EFS) on Amazon Bedrock, where it is in beta, are here:

https://docs.aws.amazon.com/bedrock/latest/userguide/anthropic-efs-enterprise-data-controls.html

The same guide is the reference for storage, keys and Safety Cases on Bedrock, so it answers all three of his tasks. He should take particular care with storage, because EFS is live only after the company connects its own Amazon S3 bucket, even if Bedrock already lists EFS as `enabled`.